A key cleanup in Google Cloud can make the contents of an Enterprise Frontier Safeguards (beta) customer-owned storage bucket impossible to read. That outcome follows if the bucket's encryption key or its key versions are disabled or destroyed, or if the key's grant to Cloud Storage is taken away. Exclude that Cloud KMS key from such cleanups, and don't swap in another key as the bucket's default key.